**Deleting `/etc`, your home folder, or a parent of your project in Claude Code**

An `rm` or `rmdir` pointed at `/usr`, `/etc`, or `/data` gets special handling in Claude Code, because each of those sits directly under the filesystem root. The same handling applies to the root itself, to your home directory, to the working directory of the session, and to every directory above that working directory. Claude Code groups these targets under the name critical paths and checks removal commands against them before the commands run.